**My manager says a review with zero findings means the reviewer didn't look hard enough. Does that hold for auditing an eval of a Claude API feature?**

No. An eval audit that finds nothing wrong is a valid result, and the report should say plainly that things are fine. Manufacturing concerns to fill the page is the thing to avoid.

The thoroughness your manager wants comes from how the audit is done. Look at the eval's actual code, config and data instead of its README, and run it end to end on a handful of cases or find a recent results file. If task design, harness design, metrics hygiene, grader design and the eval's ability to detect the change you're after all hold up, report exactly that.